**How to query your Sentry errors from Claude Code**

The Sentry plugin for Claude Code lets you examine production errors, look into stack traces and spot patterns across issues by asking questions in natural language. It does this by connecting to your Sentry environment. Two slash commands, typed in Claude Code, retrieve information from that environment.

**Ask a question with /seer.** Type the command and follow it with a query in plain words. To see which errors led over the past day:

```
/seer What are the top errors in the last 24 hours?
```

To see the unresolved issues that are assigned to you:

```
/seer Show me unresolved issues assigned to me.
```

**List a project's issues with /getIssues.** This command retrieves recent issues from one specific project. Its form is:

```
/getIssues [projectName]
```

Put the name of the project you want to inspect in place of `[projectName]`.

**Read what the plugin reports.** The plugin's listing in the Claude plugin marketplace says that access to your error data is real-time. It also says the data comes with three aids: severity indicators, user impact metrics, and direct links to Sentry issues. The first two describe how serious an error is and how it affects users, and the links take you to the issues in Sentry.